A team lead wants the agent's reading confined to the project folders and asks what developers will see when it tries to look elsewhere. The Claude Code setting is the read block, `permissions.blockReadsOutsideWorkingDirectories`, one setting that the engine names on an ask. The block makes two asks. One is about a shell command that reads outside the working directories. The other, while the block is on, is about a command the model wants run outside the sandbox, since the sandbox is what holds its reads in. Where the sec-default mod is seated, an ask that names a setting cannot be loosened by a plugin a person installs. The file tools do not ask at all: they refuse such a read outright, and under sec-default that deny holds as it is.